**Cultivation timeline from a gift pyramid**

A cultivation timeline is a follow-up view that a Claude app user can ask Claude to build from a gift pyramid, the tiered breakdown of donations a fundraising campaign needs. It stretches each tier across the months it typically takes to go from the first real conversation with a prospect to a closed gift. One use is checking whether an 18-month campaign is realistic given where the organization's pipeline stands today.